**A placeholder where advice text used to be**

Code that displays or parses the advice an agent receives can start getting a placeholder after a model change, even though the agent itself still reads the advice in full. That behavior belongs to certain advisor models in Claude Managed Agents, which is in beta; an advisor is a second model consulted by the agent. Changing only the agent's model can lead here too, since the new model's valid partners might all be such advisors. Review how advisor consultations work ahead of switching either model if the application depends on the advice text.